A school's timetabling agent needs room capacities, teacher availability and exam dates, each from a different tool. The developer wants it to keep planning while those lookups run, and assumes she will have to host whatever code coordinates them.

Claude Managed Agents handles that coordination when the session has async tools, the setting that lets an agent keep working and answer messages while tool calls run. It can be turned on only at creation:

```python
session = client.beta.sessions.create(
    agent=AGENT_ID,
    environment_id=ENVIRONMENT_ID,
    async_tools={"type": "enabled"},
)
```

In such a session the agent writes scripts that call its tools, and Anthropic's servers execute them. The developer won't find a script in the event stream, because no event shows one. What she does see is the usual events for every call that runs, and her client answers those calls as they appear.